**I'm a product manager and pretty new to using Claude for research. If I connect Enterpret, what kinds of jobs would it actually help me with day to day?**

Enterpret's listing in the Claude marketplace names five kinds of work. You can find the top complaints and feature requests in your customer feedback. You can uncover the reasons customers churn and what drives your NPS (net promoter score). Sentiment trends can be tracked, and feedback can be measured after a product launch. Finally, you can pull customer evidence for PRDs (product requirements documents) and for roadmap prioritization. For a product manager, the last use might look like asking Claude to gather what customers have said about a requested feature before you write its PRD.